An HTTP 200 from the Claude API, or a `succeeded` result in a batch, does not prove that structured output fits its JSON schema. With Claude Opus 5.6 and Claude Sonnet 5.6, output that never conforms still comes back under those success labels (on Amazon Bedrock it is a 400 or a stream `error` event instead), and the call is charged. No SDK retry happens and no API error is raised, so application code has to look for the signal itself: a `stop_reason` of `"schema_enforcement_failed"`.